Before approving a new terminal for her department, a director of engineering at a large retailer wants to know whether serious companies already use it, or whether it is mostly a hobbyist tool.

Anthropic's case study on Warp, the startup whose terminal is becoming an agentic development environment, offers adoption figures. At the time of the case study, Warp served 800K monthly developers, and users at 56% of the Fortune 500 were on Warp. It names Ramp, Peloton and Docker among the engineering teams using it. The Fortune 500 figure counts companies where Warp has users, so the director should read it as a measure of reach into those companies. She can cite all three points as the case study's claims.